If you run Claude Code on Amazon Bedrock, or with telemetry disabled, and Claude seems unaware of the instructions in `AGENTS.md`, look at the version number. Sessions of that kind were among those that loaded only `CLAUDE.md` files before v2.1.281. There are two remedies: update Claude Code, or add a `CLAUDE.md` with the line `@AGENTS.md`, which imports the file so that its content arrives through `CLAUDE.md`.